When a bioinformatician wants every future Claude Science session to inherit the lab's internal normalization pipeline, the way to do it is to wrap the pipeline as a skill. A group lead can wrap the lab's LIMS API in the same way. Saved skills form a lab catalog that is shareable across the organization. Pilot champions doing this with their own tools is a strong signal of a working pilot, according to Anthropic's Claude Science adoption roadmap.